Someone who joins a live incident late, or who is not on the team, needs the current picture quickly. A short post in the Slack incident channel supplies it: two sentences of TL;DR, then impact, changes since the previous update, work underway with its owners, outstanding needs, the time of the next update, and a single chart. Anthropic's claude-tag-oncall plugin produces this situation report with the `incident-sitrep` skill.